An escape-room booking site plans an "Attach my Claude account" control for logged-in players. The first draft is an anchor tag, and the site's redirect helper answers with status 307.

Both choices need changing for Sign in with Claude, which is a beta service. Adding Claude to a logged-in account starts from a `POST` form, never a plain link. The form falls under the site's cross-site request forgery (CSRF) protection, with a token tied to the session.

The redirect that answers the form uses status 302 or 303. A 307 is wrong here because it sends the form's contents on to the next address.

If the site's Content Security Policy has a `form-action` directive, `https://auth.claude.com` must be added to it:

```text
Content-Security-Policy: form-action 'self' https://auth.claude.com
```